A craft brewery's cellar assistant reads tank temperatures and logs adjustments through tools. To tell when the work is finished, its author searches each reply for words like "done" or "complete", and the check misfires whenever the phrasing changes.

The Claude API already reports this in the response's `stop_reason` field. The value `"tool_use"` means the model is waiting for a tool result, so a hand-written agentic loop (code that alternates between model requests and tool runs) tests exactly that. In Python, with `claude-opus-5-6`:

```python
while response.stop_reason == "tool_use":
    # 1. run the tool or tools requested in response.content
    # 2. append the reply and the results to messages
    # 3. ask Claude to continue
    response = client.messages.create(
        model="claude-opus-5-6",
        max_tokens=1024,
        tools=tools,
        messages=messages,
    )
```

Every pass does those three things. As soon as `stop_reason` holds any other value, such as `"end_turn"` for a final natural-language answer, the loop exits.